Before trusting any analysis of a court demand, a deputy general counsel at a shipping company wants to be sure it rests on the right court's rules. She asks what Claude is told to do first.

Step 0 of the subpoena-triage skill, in the litigation-legal plugin of Anthropic's claude-for-legal repository, comes before any analysis of the subpoena. It tells Claude to research the applicable rule of civil procedure for the forum, which is FRCP 45 for federal matters and the state equivalent otherwise, along with the subpoena type (trial, deposition or document production).

From that research Claude is to identify four things: place-of-compliance limits, objection deadlines, privilege-log requirements and who bears costs. The skill requires citations with pinpoint references, meaning the specific provision relied on. It also tells Claude to verify currency, because rules and local variants change.